**Q: The `build-mcp-app` widget templates are plain HTML and JavaScript on purpose, right? It isn't that someone forgot the React version?**

Right, it's a deliberate choice. The widget-templates reference in Anthropic's `build-mcp-app` skill, part of the `mcp-server-dev` plugin in anthropics/claude-plugins-official, calls its templates "intentionally framework-free." The stated reasoning is about size: MCP app widgets, the small interfaces rendered inline in chat, are small enough that the hydration cost of React or Vue usually isn't worth it. The reference says "usually," so this describes the typical case. The picker, confirm dialog and progress templates accordingly work with direct DOM calls such as `document.getElementById`, and the picker builds its list rows with `document.createElement("li")`.